# Code review: attaching a screenshot in the TypeScript Agent SDK

The change under review asks Claude about a PNG using the TypeScript Claude Agent SDK. The submitted call was:

```typescript
query({ prompt: "Describe diagram.png in one sentence." });
```

**Comment 1: input mode.** A single prompt string makes this a single-shot call, and the string only names the file. Attaching an image to a message calls for streaming input. That mode is also the choice for conversational applications such as chat interfaces, for interrupting a response, and for switching the model or permission mode while the session runs.

**Comment 2: the prompt.** For streaming input, `prompt` takes an async generator that yields `SDKUserMessage` objects. A plain text message looks like `{ type: "user", message: { role: "user", content: "..." }, parent_tool_use_id: null }`.

**Comment 3: the content.** To carry an image, `content` becomes an array with a text block and an image block. Read the file with `readFile` and encode it with `image.toString("base64")`. The Python SDK equivalent of that encoding step is `base64.b64encode(Path("diagram.png").read_bytes()).decode()`.

Suggested revision:

```typescript
import { readFile } from "node:fs/promises";
import { query, type SDKUserMessage } from "@anthropic-ai/claude-agent-sdk";

async function* messages(): AsyncGenerator<SDKUserMessage> {
  const image = await readFile("diagram.png");
  yield {
    type: "user",
    message: {
      role: "user",
      content: [
        { type: "text", text: "Describe this image in one sentence." },
        {
          type: "image",
          source: {
            type: "base64",
            media_type: "image/png",
            data: image.toString("base64"),
          },
        },
      ],
    },
    parent_tool_use_id: null,
  };
}

for await (const message of query({ prompt: messages() })) {
  if (message.type === "result") {
    console.log(message.subtype);
  }
}
```

**Comment 4: follow-ups.** This generator yields once. When users can ask further questions, have it wait between yields for the user's next message.